pdfplumber is the Python library for text and table extraction in Anthropic's `pdf` skill (anthropics/skills repository). A file is opened with `with pdfplumber.open("document.pdf") as pdf:`. For each page in `pdf.pages`, `page.extract_text()` extracts text with layout, and `page.extract_tables()` returns the page's tables, each of which can be iterated row by row.

```python
import pdfplumber

with pdfplumber.open("document.pdf") as pdf:
    for i, page in enumerate(pdf.pages):
        tables = page.extract_tables()
        for j, table in enumerate(tables):
            print(f"Table {j+1} on page {i+1}:")
            for row in table:
                print(row)
```